# Troubleshooting sign-in in Claude Desktop on 3P

The first three entries concern Entra ID sign-in for the Foundry provider, set by `inferenceFoundryAuthFlow` (since version 1.19367.0). The last concerns Claude Console sign-in with the Anthropic (Claude API) provider.

**Sign-in with a code at microsoft.com/devicelogin fails.**
This is the `device-code` flow. Confirm that the Entra ID app registration has **Allow public client flows** enabled, which the flow requires. If a Conditional Access policy blocks device-code sign-in, change to `browser`, which such policies do not affect.

**Sign-in fails after changing to `browser`.**
Verify that `http://127.0.0.1/callback` is registered under **Mobile and desktop applications**. Public client flows are not the cause, because this flow works with that setting disabled.

**The `broker` flow works on some devices only.**
Linux is unsupported. The flow relies on Web Account Manager on Windows and Company Portal on macOS, where it can satisfy Conditional Access device and token-protection policies. On those systems, check that the redirect URIs were added to the Entra ID application registration.

**Chats, tasks and Code do not start after Claude Console sign-in.**
Look at `enforceConsoleSignInOrgList` (since version 5.11492.0), which is set only in an MDM profile and applies where the profile sets `forceLoginOrgUUID`. When it is on, nothing starts on the sign-in of an organization missing from the Required organization list. The app additionally renews the saved sign-in with Anthropic at every launch and starts no session when renewal fails. With the key off or unset, an unlisted organization signs in successfully and main.log records a configuration warning.